**Q: What does a clarifying question look like in enterprise-search? Example, please.**

The search-strategy skill of the enterprise-search plugin (anthropics/knowledge-work-plugins) gives one, built on the sample ambiguous query "search for the migration". The reply reports that several migrations turned up and numbers them so the user can pick:

```
Ambiguous: "search for the migration"
→ "I found references to a few migrations. Are you looking for:
   1. The database migration (Project Phoenix)
   2. The cloud migration (AWS → GCP)
   3. The email migration (Exchange → O365)"
```

The database, cloud and email migrations are made-up illustrations. The pattern matches the skill's instruction to Claude for ambiguous queries, which is to prefer a single focused question over a guess.